One Python call covers both inviting a `managed` member to a Claude Enterprise organization and lining up a group for them. The invitation email goes out with the request, and the group is assigned when the person accepts. The Enterprise Admin API key must hold two scopes, `write:members` and `write:rbac_groups`. Afterward the code can store the invite's ID, status and expiry. The SDK method for this Admin API request is `client.organization.invites.create`:

```python
client = anthropic.Anthropic()

invite = client.organization.invites.create(
    email="newhire@example.com",
    role="managed",
    rbac_group_ids=["rbac_group_01UvWxYzAbCdEfGhIjKlMn"],
)

print(invite.id, invite.status, invite.expires_at)
```